A mistyped GUID, or one belonging to an Office add-in that is already gone, leaves nothing for the claude-for-msft-365-install plugin's `clear-addin-cache` scripts to remove. They report this with a non-zero exit and the message "NOT cleared," which should not be read as a successful clear. Wiping a whole folder is the wrong response to such a miss. Running the script without arguments lists the registered add-ins, so the correct ID can be copied from there.

```powershell
.\scripts\clear-addin-cache.ps1                  # list, do nothing
```